Agent creation fails with a 400 error for a real estate startup. The developer had added two operations of his own: `web_search`, which queries the company's listings index, and `mcp__crm_lookup`, named to remind teammates where the data comes from.

Both names break the naming rule for custom tools, the user-defined operations in Claude Managed Agents (beta, header `managed-agents-2026-04-01`). A new custom tool's name can't begin with `mcp__` or `ant__`. It also can't equal the name of a built-in agent tool: `bash`, `read`, `write`, `edit`, `glob`, `grep`, `web_fetch`, or `web_search`. Any request that violates the rule gets a 400.

Renaming the tools to `listings_search` and `crm_lookup` clears both conflicts. If the developer actually wants tools from an MCP server, the MCP connector is the feature that supplies them.